`GET /api/v2/users` lists users in the Datadog REST API and takes the parameters `page[size]`, `page[number]`, `sort`, `filter` and `filter[status]`. Adding an ID, as in `GET /api/v2/users/{id}`, returns one user. A third endpoint, `GET /api/v2/current_user`, shows who the application key belongs to. The endpoint reference of the `datadog-api` skill in Anthropic's claude-tag-plugins repository documents all three, and notes that bracketed parameters need `curl -g` or percent-encoding.

```
GET /api/v2/users
GET /api/v2/users/{id}
GET /api/v2/current_user
```